An office has closed, and Lena, the IT administrator, wants to see every Zoom phone number the company holds, inspect one closely, change another and get rid of the ones nobody uses.

The Zoom Number Management API handles these tasks on two paths, according to the inventory in the Zoom plugin of Anthropic's `anthropics/knowledge-work-plugins` repository:

```
GET    /number_management/numbers                  listPhoneNumbers
DELETE /number_management/numbers                  DeleteNumbers
GET    /number_management/numbers/{phoneNumberId}  getPhoneNumber
PATCH  /number_management/numbers/{phoneNumberId}  updatePhoneNumberDetail
```

The collection path, `/number_management/numbers`, lists phone numbers with GET and deletes them with DELETE. The path ending in `{phoneNumberId}` works on a single number: GET retrieves it and PATCH updates it. Lena should note that deletion sits on the collection path; the inventory shows no DELETE on the single-number path. All four use the base URL `https://api.zoom.us/v2`.